**Reusing an existing eval for a Claude-powered application**

An eval for an application built on the Claude API has three parts: a set of input cases, a runner (or harness) that sends each input through the app, and a grader that scores each output. Teams that come to the `/claude-api build-eval` workflow often own some of these already, even if the cases are only an informal spreadsheet. The working rule is to use every piece that exists and to build only the missing ones.

A scoring function that the team already wrote is wrapped, so its logic stays intact. A script that already runs the app over inputs also stays. The workflow's scaffold does not replace it. Instead, the script receives a thin adapter that writes `results.jsonl` and a `traces/` directory in the shape defined by `report/SCHEMA.md`. The eval report depends on that output shape and on no other contract.

Existing cases call for an audit before anyone decides how much to keep. The audit covers the cases, the runner and the grader. Two questions go directly to the eval's owner, since they should not be guessed. The first is whether the inputs still represent real traffic. The second is where the expected outputs came from: written by a person, verified by a person, or produced by a model, and if so by which model.

The outcome falls into one of three levels. When the audit and the owner both trust the eval, it becomes the starting point and its grading is reused. When only the inputs hold up, they stay and the grading is rebuilt. An eval that is not trusted is treated as one source of inputs among several.